Halfway through a lease negotiation, a real estate lawyer keeps jumping between one program to check the other side's edits and another to look up the client's matters. He would rather do it all in one place. Litera's Claude marketplace listing describes that aim: Litera says it brings legal-grade document comparison and a firm's own knowledge into Claude, "so lawyers can negotiate from an exact redline and answer client, matter, and financial questions without switching tools." In practice he uploads the lease versions and asks Claude to compare them, then asks his client and matter questions in Claude as well. Comparisons need a Practice of Law Pro or Advanced license, and the firm search and Foundation tools need the matching Litera Foundation products.